Elliot starts a task in Claude Code, goes to a meeting, and returns an hour later to find it waiting on an approval question that appeared soon after he left. He has taken to carrying his open laptop around the office.

The `PermissionRequest` hook offers a way out. Hooks deterministically run logic at points in the agent lifecycle, and this event can route permission prompts elsewhere for review: to Slack, to WhatsApp or to Opus.

Slack and WhatsApp suit Elliot when he wants to review the requests himself while away from the terminal. The Opus route hands the review to a model instead. In that pattern, the hook sends permission requests to Opus so that it can scan for attacks and auto-approve the safe ones. Elliot can begin by asking Claude to add a `PermissionRequest` hook for the destination he prefers.